The Corporate Development (Corp Dev) template in the S&P Global plugin's tear-sheet skill includes a note on private targets, meaning private companies being evaluated for acquisition. For these, the profile leans heavily on its qualitative sections, which the template names as Business Overview, Strategic Fit and Relationships. The template says of this outcome that it "is expected and still highly valuable."